After spending most of a morning on three schedule problems, a care coordinator asks her supervisor how fast an automated system could have handled them.

Two timing figures appear in Anthropic's case study on Zingage, an AI agent platform for home-based care with Claude as its reasoning layer. The first concerns issues in general: average issue resolution came to under 5 minutes, down from 20–30 minutes of manual coordination. The second concerns call-outs, in which a caregiver reports being unable to work a scheduled shift. For those, the study cites under 40 minutes from caregiver call-out to confirmed replacement. The supervisor should keep the numbers apart, because one measures the average time to resolve an issue and the other measures the time until a substitute caregiver is confirmed.